**`attachVideo()` in the Zoom Video SDK for Web**

`attachVideo()` is the stream method for displaying a participant's video in the Zoom Video SDK for Web. It takes a user ID and a `VideoQuality` value, imported from `@zoom/videosdk`, and returns a VideoPlayer element that the app must append to the DOM. The older `renderVideo()` is deprecated, and the Zoom plugin's video-sdk/web skill in Anthropic's knowledge-work-plugins repository says to use `attachVideo()` in its place.

```javascript
import { VideoQuality } from '@zoom/videosdk';

const videoElement = await stream.attachVideo(userId, VideoQuality.Video_360P);
document.getElementById('video-container').appendChild(videoElement);
```